A meal-planning startup lets people log in with their Claude accounts, and it has now added Linked billing to the same OAuth app. The developer has two publishing guides open and doesn't know which one to follow.

Signing in with Claude is a Beta Service that runs through an OAuth app created in the Claude Console. When that app also offers Linked billing, it is tested and published by following the Linked billing process, the one titled "Test and publish your app." Only a confidential client, meaning an app with a back end, can add Linked billing.

Taking that route doesn't release the app from the sign-in rules. They still apply, including the rules for test users, domains and changes to a live app. The meal planner's **Test users** list, for example, still holds up to 10 people.